**Does the `ANTHROPIC_PROFILE` variable change anything lasting in Anthropic's `ant` CLI, or is it a hint for a single run?**

When you sign in with it set, the change lasts. The `ant` CLI files every sign-in under a profile, and one profile at a time is the active profile. A sign-in that names a profile, through `ANTHROPIC_PROFILE` or through `--profile`, makes that profile active:

```bash
export ANTHROPIC_PROFILE=staging
ant auth login
```

Once that sign-in completes, `staging` is the active profile, and any command that names no profile runs under it. That rule covers `ant auth login` too: a later sign-in with neither the flag nor the variable goes to `staging`. Before you make some other profile active, the active one is `default`.